**What's in the Amadeus Travel Builder plugin?**

Six components come with the Amadeus Travel Builder plugin for Claude, and each one is for writing application code against the Amadeus Travel Builder APIs:

- `activity-search` covers tours and activities.
- `airline-code-lookup` resolves IATA or ICAO airline codes to airline names.
- `airport-city-search` builds a unified airport and city typeahead.
- `city-search` matches a typed city keyword to cities.
- `flight-search` searches flights and returns priced offers.
- `nearest-airports` turns a latitude and longitude into airports within a radius.

Amadeus makes the plugin, and these six names are the ones shown under "What's included" on its Claude marketplace listing.